User environment variables are values from the user's shell that a Claude Code plugin's Model Context Protocol (MCP) configuration can substitute in. In the plugin-dev mcp-integration skill's example, `API_KEY` takes its value from `${MY_API_KEY}` and `DATABASE_URL` takes its value from `${DB_URL}`. The skill's stated best practice is to document all required environment variables in the plugin README.

```json
{
  "env": {
    "API_KEY": "${MY_API_KEY}",
    "DATABASE_URL": "${DB_URL}"
  }
}
```